A student running a jewelry side business has storyboarded three clips on a tight budget: empty hands, then a necklace held up, then the necklace worn. She wants to know the most that this could require. The QuickDesign skill describes that situation as its worst case. A 3-segment video where each segment requires a distinct prop or pose state can need 3 separate nano-banana image edits, costing about 72 credits, plus 3 reference-to-video (R2V) calls. The edits are needed because, when a prompt's action conflicts with the reference image, the image wins, and a state-matched reference runs about 24 credits per edit at 2K.

The skill tells Claude to surface this cost in the plan summary. Seeing it there, the student can choose to simplify the arc if cost is a concern.